**Bounding a skill whose files are not listed in advance**

Some MCP skills are generated on the fly and come without a list of files and sizes, so a host cannot total anything up front. If the host decides to load one anyway, it measures the content it really retrieves against the 16 MiB per-skill total and is allowed to halt loading on reaching that amount. This is how SEP-2640, the Model Context Protocol Skills Extension proposal created 2026-04-23 (Final), handles a skill entry whose `resources` field is the string `"dynamic"` instead of an array.